**The advisor's `model` field with Claude Fable 5.2**

The advisor's `model` setting names the model that gives advice to the executor, the model running the request, in the Claude API's advisor tool (in beta). Its valid values depend on the executor. With Claude Fable 5.2 as the executor, only two work: `claude-fable-5-2` and `claude-mythos-5-2`. Any other advisor gets a 400 error. Claude Opus 5 is more permissive as an executor and accepts several advisors, among them Claude Opus 5 and Claude Fable 5.1, so update the advisor at the same time as the executor.